**Test setup reports prior use by another organization**

**Test setup** in the Claude Console, like the Admin API's External Storage activate request, fails for a Google Cloud Storage bucket that another organization has used. To recover in Enterprise Frontier Safeguards (beta), delete the storage destination (Anthropic's record of the bucket) and redo the bucket setup with a new bucket name and a new empty folder. The bucket, key, and roles from the first Terraform apply stay where they are. A bucket name that is already taken gets the same fix, and the first apply's key and roles stay in your project.